An administrator can make Claude Code demand a claude.ai login on Anthropic's API or a sign-in through the Enterprise Admin Console. Doing so also stops Claude Desktop sessions running on a gateway or cloud provider. For an Enterprise Admin Console sign-in to count, two conditions must hold: `policyHelper` stays unset, and the organization is listed in `allowedAdminConsoleOrgUUIDs` or `forceLoginOrgUUID`. The managed Boolean key behind this is `enforceAnthropicSignIn`, which has no value by default and needs v2.1.329 or later.